**From one second to 24 hours: the bounds on one wait**

A single wait for an async tool result can be declared as short as 1 second or as long as 86400 seconds, which is one day. Only whole numbers of seconds are valid, so a 15-minute ceiling is written as `900`. The value belongs in the optional `max_wait_seconds` field of the Claude API's wait tool entry. Claude is told the figure, but your own tool loop has to keep time, since the API won't cut a wait short.

```json
{ "type": "wait_20261101", "name": "wait", "max_wait_seconds": 900 }
```